An answer in a chat window is not yet a deck, a doc, a spreadsheet or a sent email, and the user still has to make it into one. Anthropic identifies this leftover step as the pattern of most AI tools, which it labels conversational: a question goes in and an answer comes back. The product that Anthropic contrasts with those tools is Claude Cowork, which its product guide calls "built for the work, not just the answer."